**Q: I'm storyboarding the in-Claude sign-up for our connector. Which frames do I draw, and whose system acts in each?**

Four frames cover connector sign-up with signing in with Claude, which is in beta:

1. The person adds your connector, either from its listing or from a suggestion in a chat.
2. Claude shows a dialog box that offers **Continue with Claude**.
3. Your connector's authorization server, the component that handles the connector's login, signs the person in with Claude and creates their account. This frame is yours.
4. The person lands back in Claude, and the connector is connected.

Frame 2 appears only after you ask Anthropic to turn the dialog box on for your listing, and some people never see it, including those on the Claude mobile apps.